**Attestation won't save: will an Owner be able to push it through?**

*The Security posture page in claude.ai refused to save my attestation because of the comment I wrote. I only have Can manage, so I was going to ask an Owner to save the same thing for me. Would that work?*

It wouldn't help. The Security posture page can decline to save an attestation on account of its comment, and these refusals take no account of the member's role. An Owner is subject to them exactly as you are with **Can manage**. Your level of access is not the cause here, so moving the save to someone with a higher role doesn't get around a refusal that the comment triggered.